Your certificate choice limits how you can put a Claude Enterprise MCP tunnel stack on Kubernetes. If you issue the proxy's certificate yourself under **Your own server certificate**, you may use `kubectl apply -f rendered.yaml` or Kustomize, which accept no other option. With a setup token or **Your own CA**, use `helm install` or an Argo CD Application. To confirm that a Helm, Kustomize or `kubectl apply` deployment rolled out, run this command:

```bash
kubectl -n mcp-tunnel rollout status deployment/mcp-tunnel
```